**I built a dashboard with Claude and want to send my manager a link instead of a file. Does the Docfarm plugin do that, and does the address stay the same?**

Yes on both counts, according to Docfarm's listing in the Claude marketplace. The listing says Docfarm instantly converts content such as web pages, slides, proposals or dashboards into a secure, trackable link, where trackable means the sender can follow how readers engage with it. It also says users can tell Claude to generate documents into a permanent, shareable URL, so a dashboard made this way has a lasting address that can be passed to a manager.